**Look around the repo first, or ask the advisor first?**

*Beginner question. With Anthropic's coding prompt for Claude Haiku 4.5, is calling the advisor meant to be the very first thing the agent does?*

Not necessarily. The advisor tool (beta, Claude API) lets the executor model consult a stronger model, and the alternative Haiku coding prompt separates orientation from substantive work. Orientation means finding files, fetching a source, or seeing what's there; when a task needs it, the executor does it first and then calls the advisor. The call should come before substantive work: writing, editing, committing to an interpretation, building on an assumption, or declaring an answer.

The prompt names further triggers, including being stuck (recurring errors, an approach that isn't converging, results that don't fit) and considering a change of approach.